To get the actual contents of something listed on a Claude Enterprise chat message, note which array holds it and call the Claude Compliance API content endpoint for that array. An uploaded PDF in `files` or a tool-made spreadsheet in `generated_files` is requested by `id`. Artifacts, the versioned documents in `artifacts`, are the exception. Given this abbreviated entry from Get chat messages, the download uses the second value, `version_id`:

```json
{
  "id": "claude_artifact_01HqRsTuVwXyZa2BcDeFgH4J",
  "version_id": "claude_artifact_version_01KmNpQrSt3UvWxYz5AbCdEfG"
}
```